**If Westlaw comes back nearly empty on a state's subpoena rule, does the claude-for-legal skill have Claude hold off instead of quietly filling in from memory?**

Yes. That instruction is the "No silent supplement" rule in the subpoena-triage skill of the litigation-legal plugin. It applies when the configured legal research tool, which may be Westlaw, CourtListener, Trellis, Descrybe or a firm platform, returns few or no results for the forum's rule, variant or pinpoint. Claude is told to report what was found and stop, and not to fill the gap from web search or model knowledge without asking first. The skill gives its reason plainly: "A lawyer decides whether to accept lower-confidence sources; the skill does not decide for them."